**Briefing: Meetings and Scheduling with the LeanData MCP**

*What it is.* The LeanData MCP is a Claude marketplace plugin that links Claude with LeanData Orchestration and Scheduling. Managing meetings is one of its three stated purposes, alongside administering pools and auditing routing, and users carry out all three by conversing with Claude.

*Scheduling operations for admins.* The plugin's listing names six:

1. Checking live availability.
2. Routing and booking meetings.
3. Reassigning meetings.
4. Approving credit requests.
5. Finding broken calendar connections.
6. Pulling meeting metrics.

The fifth has its own example prompt in the listing: "List users with a broken calendar connection."

*What reps can do.* Reps have a shorter list of capabilities. They can retrieve their booking links, check their own availability and look up their meetings. When plans change, a rep can reschedule a meeting or cancel it. After a no-show, a rep can request a credit, and approval of credit requests is among the admin operations above. The listing illustrates a booking link request with this prompt: "Give me my booking link for the 30-minute intro meeting."

*Beyond scheduling.* The remaining example prompts in the listing address pools and routing. They take a rep out of rotation during PTO, ask why a lead went to a particular rep, copy a pool under a new name with weighting turned on, and remove a rep from every round robin pool he is in.